**The Scheduled tasks switch and the Routines error in Claude Tag**

**Scheduled tasks** is a switch under **Organization settings > Capabilities** on claude.ai. It is the setting to check when Claude replies in Slack with "Claude Tag is unavailable because Routines aren't enabled", where Routines means scheduled tasks. An admin turns the switch on if it is off and then mentions Claude again; a normal reply means the setting took effect. If the switch is already on, can't be changed, or doesn't clear the reply, the admin contacts the account team.